# How to build a `ZoomMtg.join()` call

These steps apply to the Zoom Meeting SDK Web Client View, the full-page meeting interface controlled through the `ZoomMtg` object, as the Zoom plugin's `zoom-meeting-sdk-web-client-view` skill describes it.

1. **Supply the four required parameters.** `signature` is an SDK JWT obtained from your backend, and from v5.0 onward it must include the appKey prefix. `meetingNumber` is the meeting or webinar number, given as a string or a number. `userName` is the display name. `passWord` is the meeting password, and its W is a capital.
2. **Attach the callbacks.** `success` is a function called when the join succeeds, and `error` is called when it fails. `ZoomMtg.init()` takes the same pair for its own outcome.
3. **Add the authentication that the case calls for.** Starting as host needs `zak`, the host's Zoom Access Key. A meeting that requires registration needs `tk`, the registrant token. Webinars need `userEmail`. From March 2026 onward, `obfToken`, the App Privilege Token, is required.
4. **Consider the two optional parameters.** `customerKey` is a custom ID of at most 36 characters, and `recordingToken` gives local recording permission.

```javascript
const joinPayload = {
  signature: signature,
  meetingNumber: meetingNumber,
  userName: userName,
  passWord: passWord,
  success: (res) => console.log('Joined meeting'),
  error: (err) => console.error('Join failed:', err)
};

if (userEmail) joinPayload.userEmail = userEmail;
if (tk) joinPayload.tk = tk;
if (zak) joinPayload.zak = zak;

ZoomMtg.join(joinPayload);
```

The `if` checks matter. The skill warns that passing `undefined` for some optional fields can cause runtime join errors, so include a field only when it has a real value.